Nadia maintains the software on her office's meeting room tablets. The installer updates all 12 tablets in a single 12-minute job, so her MCP tool has no per-tablet milestones to report. Claude Code connects to her server at a URL and ends the call after five quiet minutes, its default idle timeout over HTTP.

Her tool can send progress updates (formally, progress notifications) while it waits, counting elapsed seconds. In the MCP Python SDK:

```python
import asyncio
from mcp.server.mcpserver import Context

@mcp.tool()
async def install_on_tablets(version: str, ctx: Context) -> str:
    """Install a software version on all 12 tablets."""
    await start_install(version)
    seconds = 0
    while not await install_finished():
        await asyncio.sleep(30)
        seconds += 30
        await ctx.report_progress(seconds)
    return "All 12 tablets have the new version."
```

`start_install` and `install_finished` are Nadia's own functions. Each update resets Claude Code's timer. She should also add a maximum wait, because a job that never finishes could otherwise keep Claude Code waiting for hours.